If the command that Claude Code calls to obtain a gateway key returns nothing usable, Claude Code sends its requests carrying a placeholder key. To diagnose it, execute that command yourself and read its output. When it says the session has expired, re-authenticate with the credential provider. The command in question is the one configured in the `apiKeyHelper` setting, and Claude Code reports the problem as `Your apiKeyHelper script is failing`, or, when running non-interactively, as `apiKeyHelper failed:` on stderr.